**When a pull request's wording influences its own approval requirements**

Text in a GitHub pull request can affect which approvals it needs if the policy depends on a classifier. In Claude Approvals this happens wherever a classifier's answer feeds a `reuse` condition or the `if` condition of a rule or override, and the result can be a merge that no person reviewed. Enforcing the policy and requiring the check don't remove the exposure. The mitigation is an additional rule that asks for a person who isn't an author and has no `if` or `override`, so that no classifier's answer changes it.